**How to warm the prompt cache for a Message Batches API job**

Prompt caching lets the Claude API resume from a prompt prefix it has already processed, which cuts cost and processing time. It works with Message Batches API requests, with one caveat: batch requests are asynchronous and can be processed concurrently and in any order, so cache hits are provided on a best-effort basis. The 1-hour cache can raise the hit rate, and the procedure below is the most cost-effective way to use it.

1. Collect the message requests that begin with the same prefix, such as a long shared document or a common system prompt.
2. Send a batch that holds only one request. That request carries the shared prefix and a 1-hour cache block, and processing it writes the prefix to the 1-hour cache.
3. Monitor the job. You need to watch it to learn when it completes.
4. Submit the remaining requests as soon as that first job is complete.

The choice of the 1-hour lifetime follows from how long batches run. Batch requests commonly need between 5 minutes and 1 hour to finish, so the 1-hour cache is typically the better fit than the 5-minute cache.

Remember that caching on Messages API requests is something you turn on yourself. The switch is the `cache_control` field, which goes either at the top level of a request or on individual content blocks. In the procedure above, the 1-hour cache block is the marker that asks for the shared prefix to be cached.